Calling the Claude API from Python without passing credentials in code is possible when an Idira Secure Workload Access (SWA) workload is federated through Workload Identity Federation. spiffe-helper keeps the workload's JWT-SVID, a short-lived JWT, in a file. Once `ANTHROPIC_IDENTITY_TOKEN_FILE` points to that file and `ANTHROPIC_FEDERATION_RULE_ID`, `ANTHROPIC_ORGANIZATION_ID`, `ANTHROPIC_SERVICE_ACCOUNT_ID`, and `ANTHROPIC_WORKSPACE_ID` are set, the Python SDK picks everything up from an empty `anthropic.Anthropic()` constructor.

```python
import anthropic

client = anthropic.Anthropic()  # no credential arguments
message = client.messages.create(
    model="claude-opus-5-6",
    max_tokens=1024,
    messages=[{"role": "user", "content": "Hello, Claude"}],
)
```